After the model in a Claude app generates a file during a hill-climbing eval, the runner saves it inside that variant's directory and records it on the turn responsible:

```json
{"role":"assistant","content":"...","attachments":[{"kind":"html","ref":"v2/out/case_3.html"}]}
```

Here the page exists on disk under `v2/`, and its path is given relative to the flow root. The full report viewer of the claude-api skill displays it underneath that assistant turn. Entries placed on a trace turn this way are output artifacts, as opposed to input artifacts, which go on the `results.jsonl` row.